Grey rows in a coworking company's admin console all say "info only", and the operations lead suspects that some of them hide a read problem. The console maps the `descriptive` rating from the Security posture results of Claude Platform's Compliance API to that single label. Three different statuses carry this rating, and the Security posture page shows all three as Descriptive:

- `descriptive`: an information-only control that is reported, not rated, such as `allowed_invite_domains` with the value `example.com`.
- `not_applicable`: the control does not apply to the organization.
- `not_evaluated`: the setting, or another setting that decides whether the control applies, could not be read.

The last two can occur on any kind of control. To expose the read problems, the console should label grey rows by `status` rather than `rating`, and flag `not_evaluated` separately, because that control has no verdict in this response.